`quote-build`, the quoting skill in Claude for Manufacturing, does not accept a rate typed mid-run. A request like "use X an hour for this quote", or any rate given outside `onboarding` step 10, is not used for that run and not repeated back. The skill says the rate is not on file and offers the step 10 update, which records it with a name and a date and then prices every quote that follows. The plugin's reason is that an ad hoc rate is nobody's recorded number and the next quote would not have it.